The `effort` option in the Claude Agent SDK controls how much reasoning Claude applies. It works as a trade inside each response: greater reasoning depth is paid for with latency and token cost. A lower level uses fewer tokens per turn, where a turn is one pass through the agent loop, and so reduces cost. Not all models support the effort parameter, so confirm that the chosen model does before relying on it. The option is a field on `ClaudeAgentOptions` in Python and on `Options` in TypeScript.

```python
options = ClaudeAgentOptions(effort="medium")
```